Farida, a freelance web developer, asks Claude on her laptop to check with the Claude Code session running on her desktop at home. Claude can't find it. Her laptop session authenticates with an API key.

In cross-session messaging, Claude finds your cloud sessions and your sessions on other machines only from a session that is connected to Remote Control. Remote Control needs a claude.ai sign-in as that session's active authentication, along with its other requirements. Claude can't find those sessions with an API key, or on Amazon Bedrock, Claude Platform on AWS, Google Cloud's Agent Platform or Microsoft Foundry.

Farida signs in with claude.ai on the laptop and connects that session to Remote Control. The desktop session also has to run with Remote Control before it appears.